Noor keeps a spreadsheet in which she notes each revision of her team's research agent by hand, and she has already missed a few. The team's tooling is in Rust, and she wants the history from the API itself.

For an agent in Managed Agents, the Anthropic Rust SDK provides the beta resource `client.beta().agents().versions()`. It has a single method, `list(VersionListParams)`, which sends `GET /v1/agents/{agent_id}/versions`. Awaiting it returns a `Page<BetaManagedAgentsAgent>`. The items use the ordinary agent type, `BetaManagedAgentsAgent`, rather than a dedicated version type, so the code Noor already has for showing an agent can take each item. Listing is the only operation on this resource: `versions()` under `agents()` has no `create`, `retrieve` or `delete` method.